**Q: My script lists plugins in our Claude Enterprise org with a `read:plugins` key. Now it also has to upload new versions and delete old plugins. Same permission?**

Those calls need a different scope. A scope is a permission carried by the Enterprise Admin API key, and the Plugins API splits its two main scopes by HTTP method: `GET` endpoints accept `read:plugins`, while `POST` and `DELETE` endpoints accept `write:plugins`. Uploading a version is a `POST` and removing a plugin is a `DELETE`, so both call for `write:plugins`.

One key may carry either scope or both, and both suits a script that lists and then modifies. Some endpoints accept further scopes as well, and two other scopes also allow reads.